The "Enable Captions" button in the Zoom plugin's React `LiveTranscription` example appears only while the `isEnabled` state is false. Clicking it runs `startTranscription`, which awaits `startLiveTranscription()` on the Zoom Video SDK for Web transcription client. The `caption-enable` event carries a boolean, and the component writes that value into `isEnabled`.

```typescript
const startTranscription = async () => {
  await transcriptionClient.startLiveTranscription();
};

const handleEnable = (enabled: boolean) => {
  setIsEnabled(enabled);
};

{!isEnabled && (
  <button onClick={startTranscription}>
    Enable Captions
  </button>
)}
```